**I'm new to the Anthropic Go SDK and have been asked to script our organization's ClaudeTag Slack setup. Where in the client do those calls live?**

Look under the beta namespace `client.Beta.Organization.ClaudeTag`. It includes these services, each mapped to endpoints below /v1/organizations/claude_tag/:

| Go service | Base path |
|---|---|
| `client.Beta.Organization.ClaudeTag.SlackChannels` | /v1/organizations/claude_tag/slack_channels |
| `client.Beta.Organization.ClaudeTag.SlackWorkspaces` | /v1/organizations/claude_tag/slack_workspaces |
| `client.Beta.Organization.ClaudeTag.Bundles` | /v1/organizations/claude_tag/bundles |

All three are reached through `client.Beta`, so they are part of the SDK's beta surface. The Go names are written in CamelCase while the URL segments use underscores, so `ClaudeTag.SlackChannels` corresponds to `claude_tag/slack_channels`. The method sets differ: `SlackChannels` has five methods, `Bundles` has four and `SlackWorkspaces` has three.